**Q: I've already got experience with Stop hooks in Claude Code. Isn't `/goal` the same thing?**

They share a trigger, since both fire after every turn, but they differ in scope and in how the check is defined. `/goal` is a session-scoped shortcut: you type a completion condition, and it is active for the current session only. A Stop hook is stored in your settings file and applies to every session within its scope. The hook can also run a script when you want a deterministic check, or a prompt when you want a model to evaluate the result. Choose `/goal` for a condition that belongs to one session, and a Stop hook for a check that should apply across sessions.